A helpdesk SaaS vendor's deployment pipeline sets up a new workspace on Claude Platform on AWS whenever a customer signs up. The pipeline role currently holds `AnthropicFullAccess`, which grants `aws-external-anthropic:*`, so it could also call models, something it never needs to do.

A custom IAM policy for provisioning automation gives the CI/CD role workspace management alone:

```json
{
  "Version": "2012-10-17",
  "Statement": [
    {
      "Effect": "Allow",
      "Action": [
        "aws-external-anthropic:CreateWorkspace",
        "aws-external-anthropic:GetWorkspace",
        "aws-external-anthropic:ListWorkspaces",
        "aws-external-anthropic:UpdateWorkspace",
        "aws-external-anthropic:ArchiveWorkspace"
      ],
      "Resource": "*"
    }
  ]
}
```

The five actions let the pipeline create, read, list, update and archive workspaces. Neither `CreateInference` nor `CreateBatchInference` appears, so this policy carries no inference permissions. `Resource` is `"*"` because `CreateWorkspace` and `ListWorkspaces` are account-scoped operations, and a workspace ARN has no effect on them. The vendor replaces `AnthropicFullAccess` on the pipeline role with this policy.